After two travel-booking companies merge, an architect inherits a long inventory of monitoring subscriptions. She wants to mark the ones that can already display requests from the merged company's Claude API assistant.

OpenTelemetry tracing on Claude Platform exports traces, which are full records of requests, and 19 partner platforms accept them: Amazon CloudWatch Omni, Arize AI, Braintrust, Databricks, Datadog, Dynatrace, Elastic, Grafana Cloud, Honeycomb, Langfuse, LangSmith, Mixpanel, New Relic, PostHog, Pydantic Logfire, Raindrop, Sentry, Snowflake and Splunk.

A subscription missing from those 19 still works if it accepts the OpenTelemetry Protocol (OTLP). To connect one, an Admin adds a destination in the Claude Console or with the Admin API. That API tracing covers the Claude API, Claude Platform on AWS and Claude Models on Google Cloud (Anthropic managed). SDK tracing is configured in code instead.